A freelance developer named Priya is scoping a contract for a client who wants software agents that can earn, hold and spend digital dollars. She needs to see how much of the job an existing Claude plugin already covers before she quotes a price.

She opens the Claude marketplace listing for Circle Skills, a plugin for stablecoin apps, and reads the skills it includes:

- accept-agent-payments, for charging USDC per call
- agent-wallet-policy, for viewing a wallet's spending caps
- bridge-stablecoin, for building USDC bridging
- fund-agent-wallet, for putting USDC into an agent wallet
- pay-via-agent-wallet, for using paid services with automatic USDC payment
- recover-eco-funds, for recovering USDC from legacy Eco deposits

Her client's three needs map onto accept-agent-payments, fund-agent-wallet and pay-via-agent-wallet, so Priya lists those three in her proposal.